# MCP specification release schedule

The Model Context Protocol (MCP) specification is released every six months. Releases are generally published on the last Tuesday of March and the last Tuesday of September. Each specification version takes its name from its release date, written in `YYYY-MM-DD` format. The last-Tuesday timing is the usual pattern rather than an absolute rule, and MCP release managers publish the exact milestone dates for each individual release.